**Q: New to this. I have some tools hooked up to my personal claude.ai account. Can Claude get at them from a Slack group DM, and would it just start using them once I'm in there?**

It can use them, but not automatically. In a group DM, Claude Tag can use the connectors on your claude.ai account (the tools you linked there) under two conditions: the task is one you asked for, and you have allowed it.

This works the way personal connectors do in a channel. Claude asks you before it starts, and that part of the work runs with your permissions and is recorded under your name. Otherwise, Claude works through its own service accounts, using the connections an admin set for the workspace and the organization.